**Code review: contracted rates in Claude Code managed settings**

The change under review adds this row to the `overrides` map of `modelPricing`, the managed-only Claude Code setting that reports spend at an organization's own rates. The numbers are example contract rates.

```json
"claude-sonnet-4-6": {
  "input": 2.4,
  "output": 12,
  "cacheRead": 0.24,
  "cacheWrite5m": 3
}
```

**Comment 1: a rate is missing.** Every row must supply five rates: `input`, `output`, `cacheRead`, `cacheWrite5m`, and `cacheWrite1h`. This one has no one-hour cache write rate. Add `cacheWrite1h`, or add the legacy `cacheWrite`, which fills in whichever of the two cache write rates you leave unset.

**Comment 2: check the installed versions.** Claude Code releases before v2.1.334 require `cacheWrite`. If some developers still run an older build, the row has to carry that field.

**Comment 3: the Haiku 5.5 row lacks its long-prompt rates.** The pull request description promises them. They go in a `longPrompt` object inside the Haiku 5.5 row, which needs v2.1.334 or later. The object contains `abovePromptTokens: 100000` and the five rates. Replace each `0` below with the contracted figure:

```json
"longPrompt": {
  "abovePromptTokens": 100000,
  "input": 0,
  "output": 0,
  "cacheRead": 0,
  "cacheWrite5m": 0,
  "cacheWrite1h": 0
}
```

**Comment 4: proofread the values.** A rate that Claude Code can't parse costs you the whole row: Claude Code drops that row and keeps the remainder of `modelPricing`. An unparsable `multiplier` is dropped in the same way, while the rows stay. The other entries keep working after such a mistake, so check each row individually before deploying.